**What stops a hung or noisy shell command from wrecking a run in Anthropic's orchestration mode example?**

A timeout and an output cap. The example runs the Claude API's `bash_20250124` tool locally, and its Python handler is governed by two constants:

```python
BASH_TIMEOUT_SECONDS = 60
TOOL_RESULT_MAX_CHARS = 8000
```

Each command gets 60 seconds before it times out. The handler joins stdout and stderr into one string, and anything past 8000 characters is cut off, with a note added at the end so the model can tell:

```python
if len(output) > TOOL_RESULT_MAX_CHARS:
    output = (
        output[:TOOL_RESULT_MAX_CHARS]
        + f"\n(truncated at {TOOL_RESULT_MAX_CHARS} chars)"
    )
```

The truncation exists to keep a runaway command from filling up the context window.